**Claude Tag in approved Slack channels only**

Claude Tag can be limited to approved Slack channels in three steps, starting in claude.ai:

1. An Owner opens the **Slack** page in Claude Tag settings and turns off the switch at the top of the **General** tab.
2. They reset each workspace and channel that has its own setting, since those stay on.
3. The approval system sets up each approved channel through the Claude Tag API (beta, Claude Enterprise plan) with `enabled` set to `true`.

One-to-one DMs, channels with guests, and shared channels need more than these steps.